The Tool access setting in a Claude chat has three modes: Auto, Always available, and On demand. Auto is the default. Each mode handles connectors, meaning the services connected to Claude, in its own way. Auto lets Claude decide dynamically which to load, Always available loads all of them when the conversation starts, and On demand loads only the ones Claude finds relevant after searching. All users have these modes on Claude, Cowork, Claude Desktop, and Claude Mobile.